**How to run an incremental sync with the Google Drive API v3**

These steps follow the API reference in the google-drive plugin of anthropics/claude-tag-plugins. They use the changes feed, which is read with a cursor: a token marking how far the client has read.

1. Get the initial cursor from `GET /changes/startPageToken`. Its parameters are `driveId` and `supportsAllDrives`, and this request passes both, with `DRIVE_ID` as a placeholder:

```bash
curl -sS -H "Authorization: Bearer ${GOOGLE_ACCESS_TOKEN}" \
  "https://www.googleapis.com/drive/v3/changes/startPageToken?driveId=DRIVE_ID&supportsAllDrives=true"
```

2. Fetch what has changed since that cursor with `GET /changes`. The cursor goes in `pageToken`, which is required. `CURSOR` below stands for the value obtained in step 1:

```bash
curl -sS -H "Authorization: Bearer ${GOOGLE_ACCESS_TOKEN}" \
  "https://www.googleapis.com/drive/v3/changes?pageToken=CURSOR&driveId=DRIVE_ID&includeItemsFromAllDrives=true&supportsAllDrives=true&fields=*"
```

The example uses `fields=*`, which the reference allows only when exploring and never in production loops. A production sync names exactly the response fields it needs.

3. Add other parameters as the job requires. Apart from `pageToken`, the endpoint accepts `pageSize`, `includeRemoved`, `restrictToMyDrive`, `spaces`, `driveId`, `includeItemsFromAllDrives`, `supportsAllDrives` and `fields`.

4. Check which token came back. If the response has `nextPageToken`, further pages are waiting, so repeat the call with that value as `pageToken`. If it has `newStartPageToken`, the client is caught up and the loop ends.

5. Store the `newStartPageToken` value. The next sync begins at step 2 and sends the stored value as its `pageToken`.